Priyanka is tuning a staff portal for a kitchenware brand. Managers complain that nothing seems to happen while the assistant works, and she wants lookups to start sooner and the screen to show signs of life.

Anthropic's `commerce-agents` repository addresses this in `merchant_agent_runtime`, the merchant agent's Messages API loop. Tool calls dispatch eagerly, a behavior named `eager_tool_dispatch`: a call executes the moment its content block closes, while the model is still writing the rest of the round. For the screen there are two more pieces. `ui_partial` events carry a component while its call streams, and `eager_partial_frames` switches those frames from structural changes only to every visible change. Also, a call's `status` line goes out as the `label` of its `tool_call` event, which Priyanka can display so managers see what is running.